**Redirect URI format and error delivery in Claude Platform OAuth**

A redirect URI, the callback address registered on a Claude Platform OAuth (beta) app, must use HTTPS and must not contain a fragment. HTTP is permitted for local-development URIs on `localhost`, `127.0.0.1`, or `[::1]`. Registration also decides where errors go: `auth.claude.com` delivers them to the redirect URI only when the request's `redirect_uri` matches a registered URI. With any other value, the browser isn't redirected.